**Claude Managed Agents, August 7, 2026: four features compared**

Anthropic's August 7, 2026 announcement for Claude Managed Agents led with session spend limits, an API feature for developers who want to let a session keep running while its bill stays bounded. Three further capabilities came with it. They differ in what they attach to and in when they act.

| Feature | Attaches to | When it acts | What it does |
|---|---|---|---|
| Budget | A session | When spend reaches the cap | Pauses the session with `budget_reached` |
| Advisor | A session | Mid-turn | Gives the primary thread a model to consult |
| `inference_geo` | An agent or a session | When inference runs | Selects where inference runs |
| Repository skills | A mounted repository | At session start | Finds skills in `.claude/skills` |

The advisor is the feature that brings in another model. That model has to match or exceed the capability of the agent's own model, and the primary thread turns to it at points such as planning or a final review. Those consultations are charged at the advisor's rates.

Of the four, `inference_geo` is the one offered at two levels. The location of inference can be chosen for an agent or for an individual session.

Skill discovery depends on a folder. If a repository is mounted and its `.claude/skills` folder contains skills, those skills are discovered as the session starts. This timing contrasts with the advisor's consultations, which take place while a turn is under way.